`blockReadsOutsideWorkingDirectories` is a boolean managed-configuration key for Claude Desktop on 3P, available since version 1.46388.1. It makes Claude's file tools refuse most reads outside a Code session's folder and any folders in `allowedWorkspaceFolders`, in every mode. Shell commands are only partly limited. Users can re-open folders, even their home folder, in their Claude Code settings. Git configuration stays readable and can hold credentials. Claude Code managed settings usually win unless they include `parentSettingsBehavior: merge`.

```json
{"blockReadsOutsideWorkingDirectories": true}
```